**I found the class for one Claude API error code and figured the rest live right beside it, but my import failed. How do I track down the one I need?**

Classes for different error codes can sit in different namespaces of the SDK, so the location of one, such as Java's `com.anthropic.models.EnforcedSpendLimitReachedException`, doesn't guarantee where the others are. Each class or constant is named after its code, and searching the SDK's source for the class name shows where it is defined. To learn which codes a particular call can produce, read that method's doc comment, which lists the class or constant for each code the method can return. For the complete set of codes, look up `ErrorDetails` in the Claude API reference.